**Worked example: one batch through a PowerShell MessageDisplay hook on Windows**

A Windows user wants Claude Code's responses in plain text. The MessageDisplay hook event suits this, because it can replace assistant text on screen. The settings entry launches PowerShell:

```json
{
  "hooks": {
    "MessageDisplay": [
      {
        "hooks": [
          {
            "type": "command",
            "command": "powershell.exe",
            "args": [
              "-NoProfile",
              "-ExecutionPolicy",
              "Bypass",
              "-File",
              "${CLAUDE_PROJECT_DIR}/.claude/hooks/plain-display.ps1"
            ]
          }
        ]
      }
    ]
  }
}
```

With `-NoProfile`, PowerShell skips the user's profile and the hook starts fast. With `-ExecutionPolicy Bypass`, PowerShell may run the local script file, unless Group Policy blocks it.

The script is saved as `.claude/hooks/plain-display.ps1` in the project:

```powershell
# Read and write UTF-8 so non-ASCII text stays intact
[Console]::InputEncoding = [Console]::OutputEncoding = [Text.UTF8Encoding]::new($false)
$batch = [Console]::In.ReadToEnd() | ConvertFrom-Json
$text = $batch.delta -replace '\*\*', '' -replace '`', ''
@{
  hookSpecificOutput = @{
    hookEventName = "MessageDisplay"
    displayContent = $text
  }
} | ConvertTo-Json
```

Suppose a batch arrives whose `delta` is the line ``**Café** uses `npm test` `` followed by a newline. The first statement sets both console encodings to UTF-8, which keeps the é intact. The second reads all of stdin and parses the JSON into `$batch`. The two `-replace` operations drop the asterisk pairs and then the backticks, leaving `Café uses npm test`. Finally, `ConvertTo-Json` writes a `hookSpecificOutput` object whose `hookEventName` is `MessageDisplay` and whose `displayContent` is the cleaned line.

Claude Code shows `displayContent` where the delta would have gone. Had the script omitted that field, the line would have appeared with its markdown.